**Status text alongside `tool_reference` blocks**

*For custom tool search on the Claude Messages API, I planned to send a progress note first, then the matches with a short summary line. Fine?*

Both parts need to change. A call whose result has `tool_reference` blocks, as in custom tool search, can't be async, so it can't get a running result (a `tool_result` with `status: "running"`). The progress note is therefore out. Let the search finish, and then answer the call once with a final result, meaning a `tool_result` that ends the call. That result has only the `tool_reference` blocks, so drop the summary line too. Your other custom tools can still use async tools on Claude Opus 4.8 and newer models.